Add, verify, attach: a Google Cloud KMS key goes through those actions in that order on its way to becoming the customer-managed encryption key (CMEK) of a Claude Platform workspace. Adding takes a display name, the provider when the dialog box asks for one, and the key's full resource name. Attaching comes last and can't be undone. An Organization Admin can do the work by hand in the Claude Console, and anyone who would rather script it on Claude Platform uses the Admin API.